Employment rules in a given country change often, and they differ depending on the role, the headcount and the industry. For that reason, one skill in Anthropic's claude-for-legal repository keeps no stored table of national employment law and sends each country's questions to outside counsel through a briefing. The skill that works this way is `international-expansion`, in the employment-legal plugin.